**Doesn't the Claude API block every feature that HIPAA readiness leaves out? I figured it enforces coverage for me.**

Don't depend on that. A HIPAA-enabled organization can get a `400` naming ineligible features, but a request that succeeds isn't proof of coverage. Your signed Business Associate Agreement (BAA) is the official source of truth.

Before protected health information (PHI) goes through a feature, check:

* **Your BAA.**
* **The HIPAA Implementation Guide** (`trust.anthropic.com/resources`), which shows covered features and gives detailed configuration and compliance requirements.
* **The feature eligibility table**, which shows whether each listed feature is eligible for HIPAA readiness.

Review the PHI handling guidelines too, since some features restrict where PHI can appear. With structured outputs or `strict: true` tools, for example, PHI must stay out of JSON schema definitions.